Amara has a half-finished Claude plugin sitting in a folder on her laptop. It holds a skill that teaches Claude her newsroom's fact-checking routine and one command, a named action. She hasn't created a repository yet and assumes she must before she can see whether any of it works.

No repository is needed for a first try. Claude Code, Anthropic's command-line coding tool, can load a plugin straight from disk with this option:

```bash
claude --plugin-dir
```

The option starts Claude Code with the plugin loaded from a local folder, so Amara points it at the folder on her laptop and tries the skill and the command in that session. This shows her the Claude Code behavior. Since Chat and Cowork load different parts of a plugin, she should test those surfaces too before publishing.